Ingrid, a marketing coordinator, has a folder on her desktop called `new stuff for claude` holding her company's style instructions. Before handing it over to Claude, she wants to know what the folder should be called and which files it must contain.

For a custom skill, the folder is named after the skill, and the directory name must match the `name` field in `SKILL.md`. A skill with `name: brand-guidelines` lives in `brand-guidelines/`. `SKILL.md`, which holds the skill's name, description and instructions, is the only required file:

```text
brand-guidelines/
├── SKILL.md      # required
├── references/   # optional
├── assets/       # optional
└── scripts/      # optional
```

The three subfolders are optional and hold material that `SKILL.md` points Claude to. Ingrid can rename her folder to match `name`, start with `SKILL.md` alone, and add subfolders when she has supporting material.